# Worked example: a streaming `vertex-raw-predict` gateway for self-hosted Claude Managed Agents

A team runs a self-hosted Claude Managed Agents server and routes model calls through a model gateway that accepts the `vertex-raw-predict` request format. The gateway takes one long-lived key, and the team wants replies to arrive while the model produces them. Their YAML settings file contains the following, with an example hostname and placeholder model IDs:

```yaml
inference:
  provider: gateway
  gateway:
    url: "https://gateway.example.com/models/{model}:rawPredict"
    format: vertex-raw-predict
    streaming: true
    model_map:
      "<model-id-agents-name>": "<id-the-gateway-expects>"
  credentials:
    supplier: env
    env:
      var: GATEWAY_KEY
```

The URL carries `{model}` at the spot where the model ID belongs, a marker that `bedrock-invoke` URLs also use. It finishes with `/{model}:rawPredict` because this format demands that ending.

Streaming has to be requested here. `inference.gateway.streaming` starts as `true` only for `anthropic-messages`; for `vertex-raw-predict` and `bedrock-invoke` it starts as `false`.

Although streaming is on, the configured URL keeps `:rawPredict`. The server sends the streamed call to the same address with `:streamRawPredict` substituted. Had the format been `bedrock-invoke`, the server would have appended `-with-response-stream` to the URL instead.

`model_map` translates an ID that an agent names into the gateway's ID. Its value is quoted, as every value in this map must be, and the map can't be supplied through an environment variable.

Finally, the `env` supplier requires `inference.credentials.env.var`. That setting holds the name of the variable, here `GATEWAY_KEY`, and the key itself sits in the server's environment under that name. A team using the `azure` supplier would need `inference.credentials.azure.scope` in its place.